**Zoom Agentic Search only looks at Zoom conversations, right?**

No, its reach is wider than that. Zoom Agentic Search, an AI enterprise search product powered by Claude, lets users search their Zoom conversations and their connected data sources in one place. The Claude Marketplace listing calls this capability "Search across sources." Questions are asked directly within Claude, and the listing says the synthesized response can use the latest meeting summaries, work conversations, documents and connected data sources as context, so Zoom conversations are one input among several.